**Thinking blocks in a reply, Rust SDK. How do I read them?**

Iterate over the message's content. In the Anthropic Rust SDK (beta), `message.text()` gives you the reply's text, and anything else is read by matching on the blocks in `&message.content`:

```rust
let message = client.messages().create(params).await?;
for block in &message.content {
    match block {
        ContentBlock::Thinking(block) => println!("Thinking: {}", block.thinking),
        ContentBlock::Text(block) => println!("{}", block.text),
        _ => {}
    }
}
```

A content block is one piece of Claude's reply. The `ContentBlock::Thinking` variant carries its content in `block.thinking`, while `ContentBlock::Text` carries it in `block.text`. The final `_ => {}` arm skips every other kind of block that this loop doesn't handle.